Anthropic disregards response files that arrive after an investigation request has ended. If someone on your team drops a fresh JSON file into `review-responses/` in the Case bucket at that point, the upload neither registers as a response nor restarts the review. This rule in Enterprise Frontier Safeguards (beta) follows from how a Safety Case closes: once the `status.type` in its file is `closed`, the Safety Case doesn't reopen.